**Finding the refusal reason: result field or caught error**

A Claude Code mod looks in one of two places to learn why a prompt or command was refused, for instance after the user interrupted a turn. When the call rejects, the mod must catch the error and check its message, which ends with the reason; this is how `$.command.run` behaves. When the promise resolves, the reason sits in a `drop` field and no prompt has been queued; that is the behavior of `$.prompt.submit`, read like so in JavaScript:

```javascript
const result = await $.prompt.submit({ text })
const reason = result?.drop ?? ''
```

That `await` doesn't belong in a handler running while Claude works.